**Q: Is there a call that gives me every API key in my organization?**

Yes. The Claude API has a List API Keys endpoint, reached with an HTTP GET request to `/v1/organizations/api_keys`. The full URL is `https://api.anthropic.com/v1/organizations/api_keys`.

Results are paginated, so one request returns one page of keys rather than the whole set. A page holds 20 items unless you change the `limit` query parameter, and the `has_more` field in the response says whether more results remain in the direction you requested. One exception to "every key": Admin API keys appear only if you ask for them, which is relevant to the `key_types[]` filter on the same endpoint.